An application that must have Claude retrieve URLs on several platforms has one API common to them all. It works with all models on Microsoft Foundry (Anthropic-hosted or Azure-hosted), Claude Models on Google Cloud (Anthropic managed), Claude Platform on AWS and the Claude API. Azure-hosted Foundry accepts only the basic web fetch version, `web_fetch_20250910`. The common API is the Messages API, with a `web_fetch` tool placed in the request's `tools`.